Claude Design has no image model and isn't built for image generation, which makes it a poor fit for logo design, though Nate Parrott, its builder at Anthropic, notes that people still try. He recommends bringing in the logo and assets one already has. The rest of the product works similarly: Claude creates options and starting points so the user doesn't face a blank canvas, and the user chooses what is good, either on its own or as a combination of multiple versions.